Which retirement date governs a Claude model depends on who operates the platform. Where Anthropic is the operator, which is true of Microsoft Foundry, Claude Models on Google Cloud (Anthropic managed), Claude Platform on AWS and the Claude API, the answer is on Anthropic's model deprecations page. These platforms can still diverge from one another for a given model, and any such exception appears there as a separate date marked with the platform's name.